The nf-core/sarek reference is a file in the nextflow-development skill of Anthropic's Bio-Research plugin, which lives in the GitHub repository anthropics/knowledge-work-plugins. It documents the sarek variant-calling pipeline at version 3.7.1, and its run commands pin that release with the `-r 3.7.1` flag. A note at the top tells anyone moving to a newer version to check the releases page at https://github.com/nf-core/sarek/releases for breaking changes and then update the version number in the commands.